The "retention overrides" 503 on the Compliance API local session list endpoint, whose message says the index cannot currently evaluate retention overrides for this page, has two remedies. One is to retry later, starting over without the `page` parameter. The other is to narrow the `created_at` window until the request succeeds, then export the skipped range separately on a later run. Parking the walk is risky: a list page token older than 24 hours is still accepted, but it is re-evaluated against the current retention boundary and can skip sessions.